**Q: After a Claude Desktop device moves to the Enterprise Admin Console, is anything in my MDM profile still honored? It includes `forceLoginOrgUUID`.**

Four things are. If the managed profile sets any key other than app-behavior keys, and `forceLoginOrgUUID` counts as such a key, a device on the console's configuration still takes these from the profile:

- The network proxy keys
- `disableWslSessions`
- The keys that keep a device on its managed profile
- `isLocalDevMcpEnabled` set to `false`, for local (stdio) servers in the console's managed MCP servers only

The last item is narrow, since it doesn't block local MCP servers that users add. Other settings, such as the inference provider, restrictions, and telemetry, come from the console.